# Timeline: the last minutes of a report-writing session

A Claude Managed Agents (beta) session turns an uploaded spreadsheet into a summary document. The application wants the document and then wants the session gone. The times below are illustrative.

**14:00:00.** The agent writes the summary at the end of its last turn, and the session becomes `idle`.

**14:00:01.** The application looks at the session's file list and finds no summary. This can be normal: output written at the end of the final turn may need a few seconds after `idle` to be listed. The application holds off.

**14:00:06.** A second look shows the summary, and the application downloads it. The order matters because files that the session produced are scoped to it and are permanently deleted along with its filesystem.

**14:00:10.** One workflow run is still open. Deleting now might succeed or might come back with a 400 error, `idle` status notwithstanding, and archiving is equally uncertain. The application sends a `user.message` asking the agent to stop its runs. Waiting for each run to end would also work.

**14:00:40.** The runs have ended and the session is `idle`. A `running` session could not be deleted here and would first need a lone `user.interrupt` event. The Python SDK call is:

```python
client.beta.sessions.delete(session.id)
```

**Afterward.** The record, the events and the sandbox are gone for good. The spreadsheet survives because it was uploaded through the Files API. The agent, its environment, skills, vaults and memory stores are independent resources and are unaffected.